**Reviewing contributors to repositories that agents work in**

Do your sessions use Git repositories with many contributors? Then list who can commit to them ahead of the upgrade to self-hosted Claude Managed Agents 0.20.0. That release directs agents to follow skills found in the repository, so committed files can act as instructions. The location agents are pointed to is the repository's `.claude/skills` directory.